`CreateInference` in a `Deny` statement closes only `POST /v1/messages` on Claude Platform on AWS. `CreateBatchInference`, which authorizes `POST /v1/messages/batches`, is a separate IAM action and is not blocked by that deny. Denying only the batch action likewise does not block synchronous calls. To prevent all model calls, deny both:

```json
{
  "Effect": "Deny",
  "Action": [
    "aws-external-anthropic:CreateInference",
    "aws-external-anthropic:CreateBatchInference"
  ],
  "Resource": "*"
}
```